A data analyst schedules Claude Code with `-p`, its non-interactive mode, and saves the output to a file. One morning the file holds a paragraph followed by an error line. Another morning it holds only the error line. He wants to know where to look for interrupted answers.

The error is Claude Code's `The response above may be incomplete` message, and its location depends on the output format. With the default text output, Claude Code prints the last block of text it still holds from earlier in the turn, followed by the message. When it holds none, for example because it compacted the conversation mid-turn and cleared that text, the message prints alone. With `--output-format json` or `stream-json`, the message is reported in the `result` field.

Before v2.1.219, `-p` text output printed only the message and dropped the response already produced.